**Customer use** is the organization setting that determines how far one acceptance of the end-customer zero data retention (ZDR) terms reaches. It matters when a company offers ZDR from several organizations that are linked in Anthropic's Verification Portal. An admin accepts the terms a single time, in an organization on the Claude API. Each linked organization set to **Customer use** is then covered, with one exception: HIPAA-ready organizations aren't covered by that acceptance.